Anyone able to describe a problem can become someone who builds its solution: Anthropic reached this conclusion about agentic coding after sitting down with employees from across the company. Anthropic saw the effect as going beyond faster traditional development, since the line between technical and non-technical work was dissolving. The interviews and the conclusion appeared on July 24, 2025, in the article "How Anthropic teams use Claude Code".